Two Claude Code sessions are open on Kenji's game repository, one fixing physics and one refactoring input handling, and both need to change the same player file. To keep them apart he has been copying the whole folder by hand.

Worktrees do this properly. A worktree gives each session a separate git checkout, so parallel sessions each edit their own copy of the files. They are how Claude Code isolates tasks that touch the same files, and Kenji should use one for each session that he runs himself.

Other approaches use them too. A session dispatched from agent view (the research-preview screen opened with `claude agents`) moves into its own worktree before it edits files, and spawned subagents can each get one. Agent teams don't isolate teammates this way. Worktrees support parallel work but are not themselves a way to run agents.